**Q: The Figma plugin from Anthropic's marketing team redesigned ad images, didn't it?**

No, it varied the text. Anthropic's July 24, 2025 article "How Anthropic teams use Claude Code" said the Growth Marketing team developed a Figma plugin that identified frames and then programmatically generated ad variations by swapping headlines and descriptions. It could generate up to 100 variations. Anthropic reported that the plugin reduced hours of copy-pasting to half a second per batch of ads. The plugin was one of two tools from that team in the article; the other was an agentic workflow that processed CSV files of ads.